An organization that had the standalone Claude Science app enabled doesn't automatically get Claude Science (beta) in Claude; an admin still needs to switch it on. During that process, the network access choice deserves attention, because it usually begins in the on position and covers the whole organization. To start, the admin goes to **Organization settings > Claude Science**, selects **Set up**, and follows the steps.